**The secure sign-in form in Claude Desktop on third-party (3P)**

The secure sign-in form is a prompt that Claude can show in a task when a website needs the user to sign in. It requires Claude Desktop on third-party (3P) version 20.3155.0 or later. The user types a password or a one-time code into the form, and Claude Desktop enters the value on the site. What the user types stays only in memory and isn't sent to Anthropic. The design aims to keep the entry out of the conversation with Claude, but some risk remains: if the site displays what the user entered, Claude may be able to read it.